**Stopping all security review calls, or the whole plugin, in Claude Code**

To stop every security review that calls a model with a single setting, a user of the security-guidance plugin in Claude Code sets the environment variable `ENABLE_CODE_SECURITY_REVIEW=0`. That covers both the review after each turn and the review on commits; the per-edit pattern check uses no model and is not among them. Shutting off everything the plugin does, while leaving it installed, takes a different variable: `SECURITY_GUIDANCE_DISABLE=1`.